# Why the Docker Compose shutdown uses two terminals

Stopping work before an upgrade of self-hosted Claude Managed Agents on Docker Compose involves two terminals with separate jobs. One runs Compose, and the other talks to the server as a client.

## Terminal 1: Compose commands

Compose passes `ANTHROPIC_BASE_URL`, `ANTHROPIC_API_KEY`, and `ANTHROPIC_AUTH_TOKEN` from this terminal to the server, which would then use them for model calls. Start by clearing them:

```bash
unset ANTHROPIC_BASE_URL ANTHROPIC_API_KEY ANTHROPIC_AUTH_TOKEN
```

Next, describe any customization. Export a custom project name as `COMPOSE_PROJECT_NAME`. If the stack has extra Compose files, put all of them in `COMPOSE_FILE`, without leaving out `docker-compose.yml` or an existing `docker-compose.override.yml`:

```bash
export COMPOSE_FILE=docker-compose.yml:docker-compose.egress.yml
```

## Terminal 2: watching sessions

The second terminal points to your self-hosted server. Once clients have stopped sending messages, use it to see what is still active:

```bash
ant beta:sessions list --status running
```

Run it repeatedly until no session is running. For a session that doesn't finish, interrupt the agent. If you run workers outside the stack, stop their sessions gracefully too.

## Between the two: a timed wait

An empty list isn't the signal to return to Terminal 1 immediately. Idle sandboxes still have to save their memory store files. Look up `CMA_SANDBOX_MAX_IDLE` in the old `.env` and wait 1 minute longer than that value. A stack that kept the default waits 2 minutes, and one set to 5 minutes waits 6. After the wait, the sandboxes can be stopped from Terminal 1.